# Questions and Answers: How the Early Reachability Audit Counts

The Early Reachability Audit is stage 2 of the attack-surface-analysis skill in the Claude Security plugin for Claude Code. It inventories code reachable before a boundary: authentication, victim interaction or a gating protocol state transition.

**Which numbers does the audit report?**
Its checklist lists entry points; LoC (lines of code) before each boundary, given as an absolute figure and as % of core, with "core" defined; items per boundary and per intent class; state-ordering findings by shape; and unintended-early and boundary-bookkeeping findings by boundary. An unintended-early item is one whose function does not require running before the boundary.

**How wide is the comparison behind those numbers?**
Claude is told to set every message type against every state across every configuration. However wide that sweep is, each claim must rest on a recorded trace.

**What makes an inventory item countable?**
It needs a recorded trace that begins at a named entry point. An item lacking one is unproven, so it is listed on its own and contributes to none of the counts.

**What if an important-looking item cannot be traced?**
When a trace cannot be completed but the item would rank high on exposure and complexity, the instructions have Claude pause and ask the user.

**Do findings face a further test?**
Yes. Each finding has to be confirmed by a clean agent, which is given the claim and its coordinates and never the auditor's trace or notes.

**Where do findings go when the clean agent does not confirm them?**
Refuted and unresolved items are recorded separately and, like unproven items, are excluded from all counts.